Code that looks up each thread's agent by ID finds nothing to look up on some threads in Claude Managed Agents (beta). An `id` and a `version` appear for agents you listed yourself, either as subagents or in `predefined_agents` under `workflows` in `multiagent`. A workflow, the program an agent writes to run many agents, can also define agents of its own, and those have neither value. Before reading an ID, check the thread's `agent` field (`Agent` in C# and Go): `type` set to `inline` marks a workflow-defined agent, known as an inline agent.